**Reference: five variables that affect the self-hosted Claude Managed Agents Compose stack**

The Docker Compose stack runs self-hosted Claude Managed Agents on one machine for development. Run its `docker compose` commands in one terminal, and keep a second terminal for the `ant` CLI.

**`ANTHROPIC_API_KEY`.** In `.env`, this is the Claude API key. If the Claude API rejects it, correct the value and run `docker compose up -d` again. Compose prefers a value set in your shell over the file, so run `unset ANTHROPIC_API_KEY` first when the shell defines one.

**`ANTHROPIC_BASE_URL`.** The `ant` terminal sets it to `http://127.0.0.1:8400`. Starting the stack from a terminal with that value sends the server's calls to itself instead of the Claude API, and readiness stays `degraded` or every turn fails. Repeat `docker compose up -d` where the variable isn't set.

**`CMA_DOCKER_SOCKET`.** This `.env` entry tells the workers, which run the sandbox containers, where the Docker daemon's socket is. A worker unable to reach the socket exits and names the variable in its message. Set your daemon's socket path and rerun `docker compose up -d` in the Compose terminal.

**`CMA_PG_USER`.** When `docker compose up` stops with `required variable CMA_PG_USER is missing a value`, a new install needs `CMA_PG_USER=cma_server` in `.env`, followed by `docker compose up --build -d`. Don't add the line during an upgrade, which has a dedicated fix.

**`COMPOSE_PROJECT_NAME`.** Export it if you chose your own project name, before permanently erasing agents, sessions and their files:

```bash
docker compose down --remove-orphans -v
docker volume rm $(docker volume ls -q --filter label=cma-server.project=cma-server)
```

The first command deletes the database and the second the session volumes. Also replace `cma-server` after `project=` with your name, or another stack's data can be deleted.